If it is relevant to the design being explored, a component or layout preview should appear on a light background and on a dark one, and the page should have a context toggle. Claude receives this guidance when building interactive HTML explorers for visual design from the design-playground template. That template is part of the Playground plugin's playground skill in the anthropics/claude-plugins-official repository.